The developer tools team at a robotics company sends a survey every quarter asking where people run Claude Code, so it can decide which editor setup guides to write. Few people answer.

Two fields in the Claude Code Analytics API, an Admin API endpoint on the Claude API, give the answer from recorded usage. `terminal_type` names the terminal or environment in which Claude Code ran; `vscode`, `iTerm.app` and `tmux` are example values, not a complete list. `is_remote` is `true` when usage came from remote Claude Code sessions and `false` when it came from local ones.

This Python code counts sessions per environment, where `records` holds a day's `data` entries:

```python
from collections import Counter

sessions = Counter()
for r in records:
    sessions[(r["terminal_type"], r["is_remote"])] += r["core_metrics"]["num_sessions"]
```

The data covers usage authenticated against the company's Claude Console organization.